**Q: My token logs look low since we enabled server-side fallback on the Claude API. I log `usage` once per response. What am I missing?**

You're missing every attempt except the one that answered. With server-side fallback (beta), a refused request is retried on another model, so one response can involve several attempts. The top-level `usage` counts describe only the attempt that produced the returned message. They never add tokens from different models together.

The complete record is `usage.iterations`, which has an entry for each attempt with its own model and token counts. Log that array instead, keeping each entry tied to its `model`, since each attempt is billed at the prices of the model that ran it. Bear in mind that a declined attempt reports tokens whether or not it was billed.